The order history page at Dana's online tea shop is already slow for longtime customers, and a colleague's new change touches the same database code. Dana wants to find out before merging whether the change could make things worse.

Performance is one of four review dimensions in the code-review skill of Anthropic's Engineering plugin, published in anthropics/knowledge-work-plugins. This dimension covers six kinds of problem: N+1 queries, unnecessary memory allocations, algorithmic complexity (such as O(n²) in hot paths), missing database indexes, unbounded queries or loops, and resource leaks.

Dana passes the change to `/code-review` as a pull request URL, a diff or a file path. She also writes "This is a hot path", which the skill lists as an example of context that helps focus the review.